**Pipeline triggers on my `@claude` comment in GitLab. Claude still silent. Credentials?**

Quite possibly. In the beta Claude Code integration for GitLab CI/CD, absent credentials are one known reason that `@claude` commands get no response. Which variables to look for depends on your provider. With the Claude API, confirm that `ANTHROPIC_API_KEY` exists under **Settings** → **CI/CD** → **Variables**, added as a masked variable and protected as needed. With Amazon Bedrock or Google Cloud's Agent Platform, confirm that your cloud provider variables are present instead, since those providers do not use `ANTHROPIC_API_KEY`. Keep these values in CI/CD variables and never commit keys or cloud credentials to the repository.